Plugins API requests written without an SDK or the `ant` CLI set their own headers. Each one includes `x-api-key`, holding the Claude Enterprise organization's Enterprise Admin API key, and `anthropic-version: 2026-10-21`. A request with a JSON body adds `content-type: application/json`.

```http
GET /v1/organizations/plugins
x-api-key: <Enterprise Admin API key>
anthropic-version: 2026-10-21
```

Callers that use an SDK or `ant` do not set `anthropic-version`, because those tools send it.